**What kinds of things can a workspace rate-limit entry cover in the Anthropic Terraform provider?**

Six kinds. In the `anthropic_workspace_rate_limits` data source, `items.group` describes the rate-limit group that an entry's limits apply to, and it has one nested read-only attribute for each group type:

- `batch` stands for the Message Batches API.
- `files` stands for the Files API.
- `model_group` stands for a family of models.
- `skills` stands for the Skills API.
- `token_count` stands for the Token Count API.
- `web_search` stands for the Messages API web search tool.

These six names are also the values that the optional `group_type` argument accepts for filtering.